**Q: Why did my Claude for Government Web conversations show up as Cowork tasks in Claude Desktop? My teammate can't see hers at all.**

Where conversations land depends on your organization's settings at the time you run the import. If those settings don't give you Chat, the conversations are imported as Cowork tasks instead.

If Cowork is also off, the imported conversations don't appear in the sidebar. That may be your teammate's situation, and she should ask your administrator for Cowork.

The app version matters as well: Claude Desktop versions earlier than 1.28929.0 always import these conversations as Cowork tasks. Before running the import, update Claude Desktop to 4.29.0 or later and restart it.